**Q: Can an admin lock down where Legal Builder Hub gets community skills from?**

Yes, through an admin-controlled allowlist. In Anthropic's Legal Builder Hub plugin (claude-for-legal repository), it lives at:

```
~/.claude/plugins/config/claude-for-legal/legal-builder-hub/allowlist.yaml
```

The file declares which registries, publishers and MCP connectors community skills may use, and it is checked before the installer reads any third-party content. It has two modes. `permissive`, the default, warns on anything off-list. `restrictive` refuses anything off-list and is the mode recommended for firm or enterprise deployments. An admin who wants off-list items blocked rather than flagged therefore needs to switch away from the default.